Late in the evening, a graduate student researching trials for a thesis on a new therapy sees one stage of her run fail. She worries that the details she typed in earlier are gone. The clinical-trial-protocol-skill in Anthropic's anthropics/life-sciences repository has a rule for this in its Research Only workflow, the mode that runs Step 0 (collecting intervention information) and Step 1 (clinical research and FDA guidance). If a step fails, the skill tells Claude to do two things: ask the user whether to retry or exit, and save the current state so that the work can be resumed. The student can choose to retry right away. She can also exit, since restarting the skill automatically resumes from the last completed step.